**The `tools` parameter is normally fixed for a conversation**

The `tools` parameter of a Claude API request holds the tool definitions, and it normally stays fixed for the lifetime of a conversation. The reason is its position: tool definitions sit at the very front of the prompt prefix, the leading part of the prompt that caching reuses. Editing `tools` changes that front portion, and the entire prompt cache is invalidated as a result.